**People on my team keep saying a credential "can't manage admins." What does that phrase cover, concretely? I'm fairly new to the Claude Admin API.**

It covers inviting an admin, giving an existing member the admin role, and changing or removing someone who is an admin. In a Claude Console organization, only some credentials may do those things.

The scope on a token doesn't settle it. An access token from a federation rule can hold `org:admin`, the scope for sensitive actions, and still be unable to manage admins. A token from signing in with the `ant` CLI can, provided you're an admin and, if IP allowlisting is on, you send it from a listed address. An API key can only when an admin has turned on the exception for API keys, and a personal or service account key also needs a linked admin account.